**Code review: provisioning script for Claude CMEK on Azure Key Vault**

The script under review prepares a customer-managed encryption key (CMEK) for Claude Platform. The vault already holds an RSA key named `claude-key` that is in use for CMEK.

```bash
az ad sp create --id <client-id-from-chat>

az keyvault key create \
  --vault-name <your-vault-name> \
  --name claude-key \
  --kty oct-HSM --size 256 \
  --ops wrapKey unwrapKey \
  --tags anthropic-org-<ORGANIZATION_UUID>=true
```

**1. Client ID.** The value was taken from a chat message. IDs and names sent by email or chat must never be used. Anthropic's multitenant application is `anthropic-cmek-client-us`, it requests no Microsoft Graph permissions, and its client ID is `8635ae1a-3e5d-44e8-a4ed-e0f614466f87`.

**2. Existing service principal.** The script should keep the `id` field that this command prints:

```bash
az ad sp create --id 8635ae1a-3e5d-44e8-a4ed-e0f614466f87
```

This tenant already uses CMEK, so handle the "already exists" error by looking the value up:

```bash
az ad sp show --id 8635ae1a-3e5d-44e8-a4ed-e0f614466f87 --query id -o tsv
```

**3. Key name (blocking).** Reusing `claude-key` won't create a second key; it adds a version to the current one. A new key needs a name that nothing else in the vault uses.

**4. Key type (blocking).** Because of the reused name, the command would put an AES version on an RSA key that CMEK already uses. That must not be done, and moving an existing key to AES isn't currently supported. If migration was the intent, remove the command.

**5. Permissions.** State in the script header who can run the setup. The operator must be able to create keys in the vault and assign RBAC roles on it, and to create service principals in the Entra tenant as Application Administrator, Cloud Application Administrator, or an equivalent custom role.